# Decision guide: does a task suit a partnership like Anthropic's with Diode Computers?

Anthropic worked with Diode Computers to improve Claude's ability to auto-generate circuit board reference designs, which set out the components a chip needs to operate. In its December 12, 2025 account, Anthropic says the partnership can be replicated with any company in any domain or industry, under stated conditions. Three questions test the fit.

**Is Claude deployed in an agentic manner?** This is one of Anthropic's conditions. In the Diode task, Claude could read and write files and execute bash commands. It had access to the compiler for Zener (Diode's language for describing PCB schematics), the Zener documentation and a few examples, but nothing else.

**Are success and failure clearly defined?** Anthropic's other condition is clear criteria for both, and Diode's case shows that these can take work to establish. Chip documentation is often underspecified about exact components and parameters, so a custom testbench graded each design. It encoded higher-level requirements, such as "at least 22uF of capacitance between power and ground", in place of absolute assertions, such as "a 20uF capacitor between power and ground". The intent was an accurate signal that does not restrict the model too much.

**Does the work demand deep expertise?** Anthropic calls tasks that require deep subject matter expertise and domain-specific processes, tools and workflows great candidates for closer collaboration.

A prospective partner should also know where the improvement ends up. Anthropic says the knowledge gained by partnering with field experts is encoded in publicly released Claude models, so that it benefits all users across Claude Code, claude.ai and their own Claude-powered systems and applications.